`accessfy-auditor` is a component of the Accessfy Accessibility Checker – WCAG 2.2 plugin in the Claude marketplace. It runs a full accessibility check-and-fix loop with Accessfy, working on a page together with that page's source code. The loop has four steps in order: check the page, read the evidence, fix the code, and check again.